**Cleaning up the browser driver if my loop throws**

*My custom loop can die on an exception halfway through. How do I make sure the browser toolset still gets closed?*

Tie the close to the block that surrounds the loop, as Anthropic's manual loop for the beta browser toolset does. `MyBrowser` below is your subclass of `BetaAbstractBrowserToolset20260801`, and `backend` is your wrapper around a browser automation library. The Python SDK version opens the driver as a context manager:

```python
with MyBrowser(backend, url_policy=url_policy) as browser:
    ...  # request loop
```

The TypeScript SDK version uses `try` and `finally`:

```typescript
const browser = new MyBrowser(backend, { urlPolicy });
try {
  // request loop
} finally {
  await browser.close();
}
```

Keep all calls inside that block, because a call after `close` raises `ToolsetUsageError`.